**Keeping unreliable blogs out of Claude's web searches**

A search on a question about building leg muscle could turn up random fitness blogs with potentially unreliable information. An application on Google Cloud's Vertex AI that wants Claude to rely on authoritative material, such as the government health site nih.gov, can restrict the built-in web search tool to trusted domains only. The `allowed_domains` field does this, shown here in Python:

```python
web_search_schema = {
    "type": "web_search_20250305",
    "name": "web_search",
    "max_uses": 5,
    "allowed_domains": ["nih.gov"]
}
```